# Choosing a credential for Claude Admin API sensitive actions

Sensitive actions are the Admin API requests in a Claude Console organization that can alter access, weaken protections, or move data. The right credential depends on what the tool can send and what it has to do.

**The tool can send an access token and doesn't run as an unattended admin manager.** Use a token with the `org:admin` scope. API keys of every type are refused sensitive actions by default, so the token needs no exception. One request differs in scope: `POST /v1/user_profiles/{user_profile_id}/providers/google/data_controls` needs `user:developer` or `workspace:developer`.

**The tool can't send a token, or it is an automated job that must manage admins.** These are the two cases in which an admin can make an exception through the Console setting **Allow API keys to perform sensitive actions**. An access token from a federation rule can't manage admins, even with `org:admin`. A personal key or service account key can do so under the exception only if its linked account is an admin.

**The job touches storage privacy, telemetry, or Google Cloud data controls.** A Console Admin API key won't work for the following even under the exception, since no user or service account stands behind it:

- setting External Storage or human review on a workspace
- adding, changing, or deleting OpenTelemetry destinations, or altering their workspaces
- sending `data_controls` requests for Claude Models on Google Cloud (Google managed)

Prefer an access token for these. A tool limited to API keys needs an organization-scoped personal key or service account key.